**Spotting missing review processes before Claude Enterprise launches**

Review processes created from nothing need more time to establish than ones a company already runs, so gaps should surface before members get access to Claude Enterprise. The way to find them is to take conversation content, operational telemetry and retention in turn, and ask which current process each one feeds and who owns it. Any piece left without an answer gets flagged ahead of rollout. This mapping is part of planning visibility, the rollout decision covering the Compliance API, OpenTelemetry and retention.